Enterprise Managed Auth is the Claude connector option for connecting an organization's users to a remote MCP server without a consent screen, a behavior also called auto-connect. A separate option, adding Claude as a sign-in option, addresses another case: it lets people sign up with their Claude account while they connect. Both are for developers building a remote MCP server that people use in Claude.